An engineer on a freight-tracking dashboard plans to spend an afternoon connecting the company's own AWS encryption key to Claude, and wants to know what must be in place beforehand. The feature is customer-managed encryption keys (CMEK) with AWS KMS, and these conditions apply on the Claude side:

- CMEK is turned on for the organization.
- The Compliance API is on.
- Anthropic has approved the organization for Access Transparency.
- The person doing the setup in Claude has the right role.

The role depends on the product. Claude Platform requires an Organization Admin, while Claude Enterprise requires an Owner or Primary Owner. If the engineer holds none of these roles, a colleague who does handles the Claude steps, and the engineer passes along the key ARN after creating the key in AWS.